The brand-voice-enforcement skill in Tribe AI's Brand Voice plugin for Claude Cowork has two reference files. `references/voice-constant-tone-flexes.md` covers the "voice constant, tone flexes" mental model, in which voice stays fixed while tone adapts, along with the structure of the "We Are / We Are Not" table and an explanation of the tone-by-context matrix. `references/before-after-examples.md` contains before/after content examples for each content type, showing enforcement in practice.